`examples/` is a directory that appears in each of the Anthropic SDK repositories on GitHub: Python, TypeScript, Java, Go, Ruby, C#, PHP and Rust. Its contents are runnable programs written in that repository's language. The repositories share a naming pattern, from `anthropics/anthropic-sdk-python` to `anthropics/anthropic-sdk-rust`, so the directory is easy to locate for any of the eight languages. The set of programs is not identical everywhere, since the Rust repository lacks the refusal-fallback examples that the other seven carry.